**Variations, Performance Notes, and Further Reading**

Variations, Performance Notes, and Further Reading are the last three of the seven optional notebook sections in the cookbook-audit skill, which reviews notebooks in Anthropic's claude-cookbooks repository. Variations presents alternative approaches or extensions. Performance Notes deals with optimization considerations. Further Reading supplies links to relevant docs, papers, or deeper explanations. None of the three is required in a Cookbook notebook.